Material that turns out to be licensed, to belong to someone else, or to be fair use is the worst target for a DMCA takedown, since sending a notice on it is described as the very fact pattern behind 17 U.S.C. §512(f). That provision makes a sender liable for knowing material misrepresentations. Both points are made in the pre-delivery warning, called the loud gate, of the takedown skill in the ip-legal plugin of Anthropic's claude-for-legal repository.